When Google manages the Claude models that an application calls on Google Cloud, the Anthropic TypeScript SDK handles the connection through a dedicated package installed apart from `@anthropic-ai/sdk`. The offering's full name is Claude Models on Google Cloud (Google managed), and a project adds support for it with one command:

```bash
npm install @anthropic-ai/vertex-sdk
```

The client class delivered by that package, and the one to use for this platform, is `AnthropicVertex`.